**Giving a Claude Code plugin eval more than read-only tools**

Eval cases that must run shell commands, write or edit files, or call a plugin's MCP server tools need more than the read-only tool set. You grant the extras by name: `Bash`, `Write`, `Edit`, or a quoted pattern covering one server. List them after `--allow-tools` on `claude plugin eval` (v2.1.269 and newer), keeping any target earlier on the line so it isn't mistaken for a tool:

```bash
claude plugin eval formatter --allow-tools "mcp__plugin_<plugin>_<server>__*"
```